**Q: Is there any programmatic way to manage plugins for a company on Claude, or is it all clicking around in admin screens? And does every kind of account get it?**

There is: the Plugins API. With it, a Claude Enterprise organization can take inventory of its plugins, publish plugins and new versions from its own pipelines, pick the version that members are served, and control who can use each plugin. It can also download a plugin's files for review and check a Git marketplace before connecting it.

Not every account gets it. The API is limited to Claude Enterprise organizations. Claude Platform (Claude Console) organizations cannot use it, and neither can organizations with HIPAA readiness enabled, so confirm which kind you have before you write an integration.